A `usage.iterations` entry holds six fields: `type`, `model`, `input_tokens`, `output_tokens`, `cache_read_input_tokens` and `cache_creation_input_tokens`. Entries record attempts made under server-side fallback, the Claude API beta that retries refusals on another model. Below, `claude-fable-5` declined, and `FALLBACK_MODEL_ID` stands for the model that answered. The second entry's 412 and 264 equal the top-level counts.

```json
{
  "usage": {
    "input_tokens": 412,
    "output_tokens": 264,
    "iterations": [
      {
        "type": "message",
        "model": "claude-fable-5",
        "input_tokens": 535,
        "output_tokens": 0,
        "cache_read_input_tokens": 0,
        "cache_creation_input_tokens": 0
      },
      {
        "type": "fallback_message",
        "model": "FALLBACK_MODEL_ID",
        "input_tokens": 412,
        "output_tokens": 264,
        "cache_read_input_tokens": 0,
        "cache_creation_input_tokens": 0
      }
    ]
  }
}
```